**Mixing `isError`, `image`/`resource` blocks and `structuredContent` in one server (Claude Agent SDK)**

`isError: true`, `image` and `resource` content blocks, and `structuredContent` are result patterns for Claude Agent SDK custom tools. Setting `isError: true` lets a handler compose the error message Claude reads instead of surfacing the raw exception. `image` or `resource` blocks in the content array return images or files, and `structuredContent` carries a machine-readable JSON result. All of these can appear within the same in-process MCP server. A TypeScript handler that reports an error looks like this, and a neighboring tool is free to use another pattern:

```typescript
return {
  content: [
    {
      type: "text",
      text: `Unsupported conversion: ${args.from_unit} to ${args.to_unit}`
    }
  ],
  isError: true
};
```